**Setting a session title from a hook**

Giving a Claude Code session its title automatically, either on startup or on resume, became possible with version 2.1.152 (May 27, 2026). The work was done by a hook registered for the `SessionStart` event. That hook supplied the desired title in its output, using the field `hookSpecificOutput.sessionTitle`.